**Rules that follow you across projects in Claude Code**

Coding preferences and workflows that you want in every project on a machine can be written once. One route is symlinking files into each project's `.claude/rules/`, but a link to a target outside the working directory counts as an external import, and its rules wait for your approval before loading. The route that skips this approval is user-level rules: put the files in `~/.claude/rules/`, and Claude Code applies them to all projects on that machine.